After a model upgrade, a smart-home voice assistant began failing on every command. Its backend had always insisted that Claude call the light-control function instead of replying in prose, and now each request to Claude Fable 5.2 (`claude-fable-5-2`) comes back as a 400 error.

The culprit is forced tool use, meaning a request that compels the model to call a tool through the `tool_choice` setting. Claude Fable 5.2 rejects it. Two `tool_choice` types count as forced, and both produce the 400: `any` and `tool`. Swapping one for the other therefore changes nothing.

To get the assistant working again, the developer searches the request-building code for `tool_choice` and removes every use of type `any` or type `tool` from calls that go to `claude-fable-5-2`.